**Beyond website discovery for Anthropic's buying agent**

Customer engagement of kinds other than a visitor finding the buying agent on the website was something that Anthropic's sales team saw a path to explore, Carl Johnson wrote in September 2026. He described it as a possibility to look into rather than something already launched. The capability that he credited with opening this path is support for scheduled runs in Claude Managed Agents, the platform on which the buying agent operates.